Gareth administers Linux workstations for an engineering firm. The company retired its old code-review procedure, but developers still see it offered in Claude Code, and they can't find it in their home or project folders.

That procedure is an enterprise skill, which sits in `.claude/skills/` inside the managed settings directory. Removing it is an administrator's job: Gareth deletes the skill's directory from that location. On Linux, the path follows this pattern:

```
/etc/claude-code/.claude/skills/<skill-name>/
```

For a skill named `legacy-review`, he deletes `/etc/claude-code/.claude/skills/legacy-review/`. That path is the Linux example, and the general rule is to use `.claude/skills/` under the managed settings directory. The removal method in Claude Code depends on where a skill came from, so the personal location `~/.claude/skills/` and the project location `.claude/skills/` are the wrong places to look for an enterprise skill.